Yuki runs operations for a marketing agency on Claude Enterprise and wants the copywriters' new chats to open at a particular effort level on their team's model. She knows the setting belongs to the team's custom role but not where to click.

Here are the steps for a custom role's default effort level:

1. Click the role to edit, or create a new role.
2. Open the Models tab and select a model under Default model. Only models the role has access to can be selected.
3. Still under Default model, pick an option in the effort level dropdown list: Anthropic's recommended default effort or a specific level.
4. Click "Save changes."

The level applies to new conversations on the role's default model and can't exceed the organization's effort cap for that model. It reaches only members whose role is set to "Custom."